"Don't let infrastructure slow down your agent build," Anthropic's article of December 14, 2026, recounts an engagement by its forward deployed engineers in which an agent was getting cases wrong. The agent's summaries said only that some of the data wasn't available. Traces showed the cause: the tool fetching that data was failing on every call because an input key needed to be trimmed. Anthropic fixed the problem with one line of code.